How many strict tools fit in one request depends on which Opus model receives it. A toolset of 120 tools defined for strict tool use is far beyond the 20 that Claude Opus 5.5 allows, but it is within the 256 permitted on Claude Opus 5.6. The larger count is one example of the higher schema complexity limits that Claude Opus 5.6 has.